**Links open without the usual question**

A paralegal clicks a link to a court website in a Claude Desktop reply, and it opens at once. The app used to ask first, so he asks IT to switch the question back on.

IT can't do that. Claude Desktop v5.1231.0, released 2026-11-10, removed the "Open external link" confirmation for most links to other websites, on third-party deployments too, and no setting brings it back.

The confirmation still shows for some links, such as:

- private IP addresses
- names ending in .local or .internal
- punycode (xn--) host names
- email or phone links

He will therefore still be asked when he clicks an email link or a host name ending in .internal, while most ordinary website links open directly.